**Q: I've written plenty of skills for Claude Code. At what point should I reach for a subagent instead?**

A subagent, which runs in its own context isolated from the main conversation, is the better tool in three situations:

- You want to delegate a task to a separate execution context.
- The work needs different tool access than the main conversation has.
- You want isolation between the delegated work and your main context.

Skills are built for a different purpose: a skill's instructions join the existing context and add knowledge there. A subagent takes the task, works on it independently, and returns the results.